**After caching and batching, what comes next?**

Once prompt caching is on, input and output tokens are trimmed, and unattended jobs run in batches, a Claude API project has used the savings that leave quality intact. Every remaining reduction changes what the model can do. The safe way to proceed is to alter one setting, run the project's eval, and read cost and quality together before altering another. The first settings to receive this treatment are effort and budgets, which open the group of tradeoff levers.